InvokeModel and Converse are two Amazon Bedrock APIs through which Claude Haiku 4.5 can be called. A team whose Bedrock code is built on either one can use the model there, because both APIs sit on an endpoint where Claude Haiku 4.5 is offered. That endpoint is `bedrock-runtime`, and it expects Bedrock-style model IDs. Since Claude Haiku 4.5 is a legacy model, Anthropic suggests considering a migration to Claude Haiku 5.5, the current Haiku model.